Tracked changes that repeat unchanged wording are harder to review and look unprofessional, according to the docx skill that Anthropic published as an example on November 19, 2025. To avoid this, the skill has Claude split each replacement in a Word file into [unchanged text] + [deletion] + [insertion] + [unchanged text], so that only the words being altered are marked. The skill's name for this rule is "Minimal, Precise Edits".